Turning thinking off isn't possible on Claude Opus 5.6, where thinking is always on. Messages API code written for Claude Sonnet 5 or for Claude Opus 5, 4.8, 4.7, 4.6, 4.5, or 4.1 should therefore stop sending the `disabled` thinking type. If your Claude Opus 4.1, 4.5, or 4.6 code controls thinking with a budget, set an effort level in its place. Claude Sonnet 5.5 code has its own type to delete, `between_tools`.